**We run most of our reporting on Oracle and SAP HANA. I assume Blaze SQL for Claude only handles cloud warehouses like Snowflake and BigQuery?**

No, Oracle and SAP HANA are both on the list. The Blaze SQL listing in the Claude marketplace says BlazeSQL connects to Snowflake, BigQuery, Redshift, Microsoft SQL Server, Azure SQL Database, PostgreSQL, MySQL, AWS Athena, MariaDB, SQL Anywhere, Databricks, ClickHouse, Oracle and SAP HANA. That is fourteen systems in the main description. The listing's short summary line names two more Microsoft services, Microsoft Fabric and Azure Synapse, and it ends its list with "& more." Your Oracle and SAP HANA setup is covered by name in both the summary line and the full description.